**I've noticed Claude on Google Cloud comes in two flavors, and I honestly keep mixing them up. Would I have to switch to the Anthropic-managed one to stream big tool arguments as they're written?**

You can stay where you are. Fine-grained tool streaming, the feature that delivers a tool's input while Claude generates it and skips server-side buffering and JSON validation, works on both variants. Claude Models on Google Cloud (Anthropic managed) supports it, and so does Claude Models on Google Cloud (Google managed). For both, the Messages API status is Available across all models.

Enable it per tool: set `eager_input_streaming` to `true` on the user-defined tool and stream the request. Guard your JSON parse, because the assembled input may be incomplete or invalid.